**Checking a file from the terminal with an Anthropic API key**

Someone with a file ID and an API key can see that file's metadata with a single command. With the shell variables `FILE_ID` and `ANTHROPIC_API_KEY` set, this request goes straight to the Claude API:

```bash
curl https://api.anthropic.com/v1/files/$FILE_ID \
    -H 'anthropic-version: 2026-10-21' \
    -H "Authorization: Bearer $ANTHROPIC_API_KEY"
```

One header names the version and the other authenticates the caller. The endpoint being reached is the beta Get File Metadata endpoint, `GET /v1/files/{file_id}`.